Tomás has the ID of a file held by Anthropic's API and wants its bytes on disk. His Go code calls `client.Beta.Files.GetMetadata`, and he is puzzled that the result describes the file without being the file.

The beta Files API in the Anthropic Go SDK splits these two jobs. `GetMetadata(ctx, fileID, anthropic.BetaFileGetMetadataParams)` calls GET /v1/files/{file_id} and returns `*anthropic.BetaFileMetadata`. The content comes from `Download(ctx, fileID, anthropic.BetaFileDownloadParams)`, which calls GET /v1/files/{file_id}/content. `Download` hands back a raw `*http.Response` from Go's standard library instead of an SDK type, so Tomás reads the body himself:

```go
// query is an anthropic.BetaFileDownloadParams
resp, err := client.Beta.Files.Download(ctx, fileID, query)
if err != nil {
	return err
}
defer resp.Body.Close()
_, err = io.Copy(out, resp.Body) // out is an io.Writer
```

The two paths differ only by the `/content` suffix.